**Does the order of the two cleanup regexes matter?**

*I'd collapse whitespace first, then strip page numbers before sending text to Claude. Same result, right?*

No. The Python function in Anthropic's legal summarization guide removes page numbers first:

```python
def get_llm_text(pdf_file):
    reader = pypdf.PdfReader(pdf_file)
    text = "\n".join([page.extract_text() for page in reader.pages])

    # Remove page numbers
    text = re.sub(r"\n\s*\d+\s*\n", "\n", text)

    # Remove extra whitespace
    text = re.sub(r"\s+", " ", text)

    return text
```

`get_llm_text(pdf_file)` uses `pypdf` to extract each page and joins the pages with newlines. The page-number pattern looks for digits sitting between two newline characters. The whitespace pattern turns every run of whitespace, newlines included, into one space. If you ran that second substitution first, no newlines would remain for the page-number pattern to match.